**Restarting key validation after a region stops retrying**

A region serving Claude on Google Cloud's Agent Platform can stop retrying validation of a customer-managed encryption key before the key has passed. Validation begins again when you send that region a key once more, and resending the key it already has is allowed. The reason the region cannot use the configured key is in the `error` field of its status. In the Claude API's beta Google-managed project data controls, this state appears in the `cmek` status map as type `failed`.